**Q: I'm new to Claude Code and my repo uses AGENTS.md with a few `@` imports. How do those files get found and handed to the model?**

The built-in agents-md mod does it in its hook on `prompt.context`, the event that hands plugins the list of instruction files. This happens when the mod's `instructionFiles` option is `claude-md-or-agents-md` or `claude-md-and-agents-md`. The hook walks `$.fs.ancestors`, a call on the engine's `$` object, to find the `AGENTS.md` files above the working directory, and it answers them as instruction files of kind `project`.

Each `@` import becomes its own entry, placed after the file that imports it. Any file the engine already holds, matched by path or by content, is left out so that it does not appear twice. Under `claude-md-or-agents-md`, a project with its own `CLAUDE.md` gets nothing added.